A risk manager notices that a trader's options look pricey. He asks whether the market is pricing in more movement than the underlying has actually shown, and how sensitive the position is to changes in price and volatility.

The `/analyze-option-vol` command in the LSEG Financial Analytics Plugin, a partner-built plugin in Anthropic's `anthropics/financial-services` repository, analyzes option volatility with three components: the vol (volatility) surface, the Greeks, and an implied vs realized comparison. The comparison answers his first question by setting the volatility priced into options against what occurred, and the Greeks, an option's sensitivity measures, answer his second. The plugin's `option-vol-analysis` skill provides the domain knowledge: vol surface interpretation, the SABR model, Greeks, and implied vs realized vol. He runs `/analyze-option-vol` with valid LSEG MCP Server credentials and the relevant LSEG data entitlements.